**Lab exercise: a regression check for Claude API prompt caching in TypeScript**

Prompt caching in the Claude API is a prefix match: a changed byte anywhere in the prefix invalidates everything after it. This exercise builds a check that detects such a break.

**Step 1.** Send the same cached system prompt twice and print the usage counters. `manual` stands for a large, fixed document.

```typescript
async function ask(system: string, question: string) {
  const response = await client.messages.create({
    model: "claude-opus-5-6",
    max_tokens: 16000,
    system: [
      { type: "text", text: system, cache_control: { type: "ephemeral" } },
    ],
    messages: [{ role: "user", content: question }],
  });
  console.log(
    response.usage.cache_creation_input_tokens,
    response.usage.cache_read_input_tokens,
    response.usage.input_tokens,
  );
}

await ask(manual, "Summarize the key points");
await ask(manual, "Summarize the key points");
```

**Step 2.** Label the three numbers. The first is what went into the cache, at about 1.25x cost. The second is what came out of the cache, at a lower price that varies from model to model. The third is uncached input at full cost.

**Step 3.** Break the cache on purpose. Put `Date.now()` at the start of the system text in each call and repeat the run. The prefix now differs every time, so the later calls have nothing matching to read.

**Step 4.** State the failure condition. When requests that should share an identical prefix keep reporting zero in `cache_read_input_tokens`, a silent invalidator is present, meaning something that alters the prefix unnoticed. Besides the timestamp, the usual candidates are a UUID in the system prompt, object keys emitted in a non-deterministic order, and a set of tools that changes between requests.